After collecting several ideas for teaching sustained AI collaboration, a music theory lecturer feels stuck. Multi-week assignments, demonstrating his own AI work, and student records of their exchanges all sound reasonable, but he cannot fit everything into one term.

The Description-Discernment loop lesson in Claude Academy's Teaching AI Fluency course, which covers building shared context with AI through ongoing conversation, includes a reflection that helps him choose. It asks instructors two questions:

- Which approaches best fit your learning objectives for your students?
- Which approaches best fit your personal teaching style and preferences?

The lecturer can hold each idea up against both. If his objective is for students to notice how their exchanges change, documentation may suit it. If he enjoys working through examples in front of a class, sharing his own AI collaboration process may suit his style.